**My subagent tool has a one-line, plain description, and none of my prompts mention delegating. Do I need a special version for Claude Fable 5.2?**

Probably not. With a plainly described subagent tool and nothing else in your prompts asking for delegation, a new description is likely unnecessary. The only reason to change it is that Claude Fable 5.2 starts more subagents than your tasks need. A rewrite helps most under two conditions: the harness (the code and prompts around the model) already invites delegation, and subagents make up a large share of your token use. If you reach that point, roll out the new description in new conversations, because changing `tools` and resuming a stored conversation can return a 400 error.